**Three moments to act: a cache timeline for async tools**

Prompt caching works with async tools on the Claude Messages API. Consider an assistant that orders a lengthy code audit through an async tool, whose call stays open across turns. Three points in that conversation deserve attention.

**At the first request.** List the wait tool (the tool Claude calls to wait for an async call) in `tools` now, even if no wait is expected yet. Introducing it afterwards alters `tools`, and that invalidates the cache.

**During the wait.** Claude has answered a request with a wait call, and the audit is taking a long time. If the wait runs past the cache's lifetime, the cache is gone. To keep it, repeat that same request with `max_tokens: 0` ahead of expiry. This option isn't open to every request, and the cache pre-warming rules list those that can't use it.

**Right after compaction.** Suppose the assistant uses compaction at a token threshold and Claude's response ends at a `compaction` block while the audit is still running. A late result, meaning one delivered later in the conversation, now arrives. Sending it directly after that response can invalidate the cache starting from the call's latest result before the block, so budget for uncached input on that request.

Don't respond by trimming the audit call out of the history. After a compaction summary, dropping or editing a call that was running at that point, or its latest result before the summary, can fail the prefix check that preserved thinking applies. The outcome of that failure depends on the model.